**Onboarding Memo: What to Tell Customers Who Ask About Claude Context Editing**

To a new solutions engineer:

You will often hear, "Can we clear old tool results on our platform?" The feature in question is context editing, which selectively removes tool results or thinking blocks from conversation history as it grows. Here is what you can say with confidence.

Start with the API. Context editing comes through the Messages API, in beta, for all models on each platform that supports it.

Then ask which platform they use. AWS customers have three routes, and all of them work in beta: Claude Platform on AWS, Amazon Bedrock, and Amazon Bedrock (bedrock-runtime). A Google Cloud customer is covered whether Claude Models on Google Cloud is Google managed or Anthropic managed. Microsoft Foundry and the Claude API complete the list, with the same beta status.

Explain the header next. Beta headers give early access to experimental features and new model capabilities that are not yet part of the standard API. For context editing the value is `context-management-2025-06-27`. Say "beta" every time you describe availability, because no listed platform or model has a different status.

Finally, state the data handling status exactly as it stands. Context editing is eligible for zero data retention, with restrictions that apply to Covered Models. It is not eligible for HIPAA. Give both halves together, and keep the Covered Models qualifier attached.